**Am I locked into one of Anthropic's partner hosts if I self-host Claude Managed Agents sandboxes, or can I bring my own setup?**

You can bring your own. Self-hosted sandboxes, a beta feature of Claude Managed Agents, aren't tied to a provider, and a worker can be built on any sandboxing platform. The worker (the "environment worker") is a process on your infrastructure that claims sessions from a `self_hosted` environment's queue, runs each tool call that Claude requests, and posts the result back to Anthropic. Providers such as Cloudflare, Daytona, and Modal publish guides for their own platforms, but you aren't limited to platforms that have one. The `ant` CLI and the Python, TypeScript, and Go SDKs ship prebuilt workers. The exception is Claude Models on Google Cloud (Anthropic managed), where you write the worker yourself.